**My understanding is that the LeanData MCP only edits membership of existing pools, and building a new pool can't be done from Claude. Correct?**

That's mistaken. Admins using the LeanData MCP, which connects Claude to LeanData Orchestration and Scheduling, can set up pools as well as change them. They can create, copy and delete pools through Claude. For a pool's configuration, they can edit its settings, distribution, capping, membership rules and pool managers. One example prompt in the plugin's Claude marketplace listing combines copying a pool with a change to it: "Copy West SMB as West Mid-Market and turn on weighting."